**Code review: a recovery script for the Claude Code supervisor**

This script was proposed for macOS and Linux machines where attaching, peeking, or `claude logs` reports that the background service did not respond. That error usually means the supervisor, the process behind Claude Code's agent view (research preview), has likely stalled. The draft has problems:

```bash
claude daemon stop --any
kill -9 "$PID"
rm ~/.claude/daemon.lock
sleep 120
claude agents
```

**Line 1.** Add `--keep-workers`, which keeps background sessions running through the restart.

**Line 2.** An unconditional kill can hit an unrelated program. `kill -9 <pid>` belongs to the case where the stop command prints `was not sent SIGKILL`. Run the stop command again first, and if the process remains, check it with `ps -ww -o args= -p <pid>`. Kill it only when it is Claude Code started with `daemon`. For `is still running after SIGKILL`, the action is to wait for the process to exit and restart the computer if it never does.

**Line 3.** Deleting the lock file fits two cases. After `could not be verified as the daemon, so it was not signalled`, on any platform, find out which program has that process ID, stop it only if it's your own supervisor, then delete the file. After `was not sent SIGKILL`, delete it if `claude agents` can't start a supervisor.

**Line 4.** Two minutes is too long. On macOS and Linux, sessions stop unless `claude agents` runs within about a minute of the old supervisor ending.

**Windows.** There the message is `supervisor (pid=<pid>) is still running`, handled with `taskkill /PID <pid>` followed by `claude agents`.

Use this version and handle the four messages by hand:

```bash
claude daemon stop --any --keep-workers
claude agents
```